Halfway through a long answer about a database migration, one of Viktor's background Claude Code sessions froze. His instinct was to delete it and paste the whole prompt into a new one.

Opening the frozen session is the better move. Background sessions live in agent view, the research-preview screen opened with `claude agents`, and a supervisor starts, stops and restarts their processes. In Claude Code v2.1.200, opening a session that had stopped responding made the supervisor restart its process, and the session continued the interrupted response from where it left off. On v2.1.200 or later, Viktor runs `claude agents`, opens the unresponsive row, and lets the migration answer pick up again.